The team behind a recipe-planning assistant has spent an afternoon trying to connect its Google Cloud project to Anthropic. They waited, retried, and worked through the likely causes listed on screen, and the project still won't verify. One developer is about to post the problem in a public forum because he can't tell who handles it.

Linked cloud account problems in the Claude Platform Verification Portal have two places to go for further help: your Anthropic account team, or Anthropic support. The route to support is described at https://support.claude.com/en/articles/9015913-how-to-get-support.

Either contact applies whether the account in trouble is an AWS account, a Google Cloud project, or an Azure subscription. Whichever one the recipe team picks, its request should state the organization's name, the account's ID, and the exact message that appeared.